**Four short answers about Message Batches for Ruby developers**

Message Batches is the Claude API feature for submitting many message requests at once and reading the results afterwards. In the Claude Ruby SDK it lives under `client.messages.batches`.

*Where is the `results` method?*
It doesn't exist in Ruby. The SDK provides `results_streaming`, which takes the batch ID and is iterated with `each`:

```ruby
client.messages.batches.results_streaming(batch.id).each do |entry|
  puts entry.custom_id
end
```

*Should I compare statuses with strings or Symbols?*
Use Symbols. Both a batch's `processing_status` and a result's `type` are Symbols in Ruby. The test `processing_status == "ended"` never matches, even after the batch has finished, while `processing_status == :ended` does. The same rule applies to result types, so write `:succeeded` and not `"succeeded"`.

*Can I put my `BaseTool` or `BaseModel` class into a batch request?*
No. The `params` of a batch request take neither kind of class, so that content has to be passed as hashes. If a class already describes the structure you want, call `.to_json_schema` on it to get its schema and use that schema in the hash you pass.

*I submitted the wrong prompts. How do I stop the batch?*
Pass the batch's ID to `cancel`:

```ruby
client.messages.batches.cancel(batch.id)
```

The ID is the one on the object that `client.messages.batches.create` returned, and it is the same value that `results_streaming` expects.